Step 11 of the supplier-quote-request skill in Claude for Manufacturing is called "Ingest each bid". It tells Claude to read every bid into a supplier bid record, whether the bid came as a PDF, an email, a spreadsheet or pasted text. There is one record per response, and each value in it carries a `source_ref` saying where the value came from. The governing rule is "Map, never normalise", which means the record holds what the supplier stated.